An ambiguous request that would once have drawn a clarifying question may go ahead without one after a certain prompt change. For Claude Fable 5.1, that change is adding the autonomy block, the system prompt addition that opens with "You are operating autonomously." and discourages stopping before work is done. Since the block can lower the model's tendency to ask about unclear requests, developers adopting it should run their own tasks with it and evaluate the result.